The Coupler.io plugin for Claude, which connects Claude to a user's Coupler.io data flows, provides four tools. They are named `get-data`, `get-schema`, `list-dataflows` and `get-dataflow`. Three of the names begin with `get-` and one with `list-`, and two of the four refer to data flows directly: `list-dataflows` in the plural and `get-dataflow` in the singular.